`sessions.update()` in Claude Managed Agents (beta) changes `tools` or `mcp_servers` on one running session. The agent object, the persisted config that the session references, is left untouched. The `vault_ids` field follows a different rule: it attaches only when the session is created, so `sessions.update()` cannot be used to add it to a session that is already running.